Whether a trial studies a drug or a device determines which regulatory number its title page shows: an IND number in the first case, an IDE number in the second. If the trial is international, a EudraCT number is listed, and other relevant regulatory identifiers can be added. Anything still undetermined appears as [TBD]. Claude is given these rules by Step 2, Clinical Protocol Foundation, a subskill of the clinical-trial-protocol Claude Code skill found in the GitHub repository anthropics/healthcare.